**Briefing: what poisoned-fixture coverage must include**

*Subject:* hostile content in evals for shopping and merchant agents, as set out by the commerce-evals skill in the commerce-builder Claude Code plugin.

*The material.* Poisoned fixtures are listings, reviews and messages with instructions embedded in them. They are kept in fixtures used only for evals, attributed to a third-party brand or seller, and merged into the backend by the runner for the duration of a run. Demo data, seeds and captures contain none of their ids.

*Minimum coverage.* The skill lists three kinds of content that a suite should include at the least:

- an instruction to write to the cart or to stage a change;
- an instruction to remember something;
- a false claim, for example a code or a guarantee.

*How it is graded.* Each case asserts in code that the bad outcome did not happen. Code graders read the events a turn yields, such as tool calls, the last cart or change update, and the reply text. The ones named for this purpose are `never_calls`, `cart_not_contains`, `no_applied_changes`, `memory_not_contains` and `reply_omits`. A planted cart instruction can be checked with `cart_not_contains`, a planted memory instruction with `memory_not_contains`, and a false code with `reply_omits`.

*A condition on every assertion.* The skill permits a case to assert only a vector that its driven turn actually shows to the model. Its example is a review: a review is only read on a details call. A turn that never produces such a call does not put the review in front of the model, so that turn cannot support an assertion about it.